**If I connect Dropbox to Claude through the plugin, does Claude get to see files that I can't open myself? I assumed that connecting it might widen the access.**

No. According to its listing in the Claude plugin marketplace, the Dropbox plugin for Claude respects your existing Dropbox permissions, and in the listing's words, "Claude only works with files you already have access to." The permissions already set in Dropbox therefore mark the boundary of what Claude works with through the plugin. If you ask it to find a planning deck or summarize a document, it works within the files that your Dropbox account can already reach.